**`Release verification failed for Claude Code`**

`Release verification failed for Claude Code` is a message from `claude update` or `claude install`. It means Claude Code couldn't confirm that the release it was about to install is genuine, so nothing was installed.

```text
Release verification failed for Claude Code <version> (<reason>). The update was not installed.
```

Any version already on the machine keeps working.